Which output belongs to which command? A ski-resort snowfall reporter streams Claude's replies, and its developer built a buffer to stitch script output together from fragments that never arrive.

No buffer is needed. When the Claude API streams a request (`"stream": true`) that uses the code execution tool, Anthropic's sandbox where Claude runs Bash commands and edits files, results are not sent as deltas. Only the tool's input streams in pieces. Each result block is delivered complete inside one `content_block_start` event:

```sse
event: content_block_start
data: {"type": "content_block_start", "index": 2, "content_block": {"type": "bash_code_execution_tool_result", "tool_use_id": "srvtoolu_xyz789", "content": {"type": "bash_code_execution_result", "stdout": "...", "stderr": "", "return_code": 0, "content": []}}}
```

The handler can read `stdout`, `stderr` and `return_code` straight from that event. Matching is done by ID: `tool_use_id` equals the `id` of the earlier `server_tool_use` block that started the command, here `srvtoolu_xyz789`.